The `/review-contract` skill in Anthropic's legal plugin directs Claude to review governing law and dispute resolution clauses for choice of law, the dispute mechanism (litigation, arbitration, mediation first), venue and jurisdiction for litigation, arbitration rules and seat, jury waiver, class action waiver, and prevailing party attorney's fees. It flags four common issues: an unfavorable jurisdiction such as an unusual or remote venue, mandatory arbitration with rules favorable to the drafter, a jury trial waiver without corresponding protections, and no escalation process before formal dispute resolution.